**Q: How do I approve a spend limit increase request from Go code?**

The Anthropic Go SDK has a beta method for this, `client.Beta.Organization.SpendLimits.IncreaseRequests.Approve`. Pass a context, the increase request's ID as a string, and a body of type `anthropic.BetaOrganizationSpendLimitIncreaseRequestApproveParams`.

```go
var body anthropic.BetaOrganizationSpendLimitIncreaseRequestApproveParams
resp, err := client.Beta.Organization.SpendLimits.IncreaseRequests.Approve(ctx, spendLimitIncreaseRequestID, body)
```

The SDK sends POST /v1/organizations/spend_limit_increase_requests/{spend_limit_increase_request_id}/approve. Watch the result type: `Approve` returns `(*anthropic.BetaOrganizationSpendLimitIncreaseRequestApproveResponse, error)`, a response type of its own. The neighboring `Get` and `Deny` methods return `*anthropic.BetaSpendLimitIncreaseRequest`, so code that handles their results won't accept `resp` unchanged.